**What needs no follow-up after moving Claude Desktop data**

Most kinds of data need an action from you after a move to another computer in Claude for Government, such as turning on skills or entering a local MCP server's environment variable values again. One category needs nothing: your memory and some of your app preferences. Claude Desktop puts these in the export zip file, and when you import the file as your own there is nothing further to do for them.